**My home Wi-Fi dropped and the web view lost my Remote Control session. Claude Code still looks fine on the laptop. I assume it always reconnects on its own?**

That holds for an interactive session. If Claude Code is running and shows no failure, an interactive session reconnects by itself once the machine is awake and online, and you needn't do anything.

Server mode, which you start with `claude remote-control`, behaves differently. When the machine is awake but can't reach the network, Claude Code gives up after roughly 10 minutes and the `claude remote-control` process exits. After an outage that long, you have to restart the server yourself.